Beyond AWS, Google Cloud and Microsoft Entra ID, Workload Identity Federation for the Claude API accepts identity tokens from several other providers and exchanges them for short-lived Anthropic access tokens:

- **GitHub Actions:** CI workflows use the Actions OIDC token.
- **Kubernetes:** self-managed and on-premise clusters use projected service-account tokens.
- **Okta:** service applications use the client-credentials flow.
- **SPIFFE:** workloads present JWT-SVIDs issued by SPIRE, Idira Secure Workload Access, or another conformant issuer.